In a Cowork cloud session, a hook may approve a request and include a `setMode` update in its allow, yet that update has no effect while everything else in the approval goes through. This is intended behavior introduced by Claude Code 2.1.300, and the hook type it concerns is `PermissionRequest`.